**Q: I grouped my Claude Enterprise cost query by actor. Which fields tell me who the person is and how much they spent?**

On a Usage and Cost Analytics API cost row grouped by actor, `group.actor.user_id` and `group.actor.email_address` identify the member. Their spend is `cost.amount`, given in minor units of that row's `cost.currency`, such as cents. In Python, confirm that the actor exists and is a user before you touch `user_id`:

```python
client = anthropic.Anthropic()

cost_rows = client.beta.organization.analytics.cost.list(
    starting_at="2026-06-01T00:00:00Z",
    actor_types=["user_actor"],
    group_by=["actor"],
    limit=1000,
)

for cost_row in cost_rows:
    actor = cost_row.group.actor
    if actor is not None and actor.type == "user_actor":
        print(f"{actor.user_id}: {cost_row.cost.amount}")
```

Calling the cost endpoint requires the `read:analytics` scope.